Decisions between tool calls do not always need another trip through the model. Claude can put them in Python, letting one tool's result determine what runs next:

```python
path = "/tmp/example.txt"
file_info = json.loads(await get_file_info({"path": path}))
if file_info["size"] < 10000:
    content = await read_full_file({"path": path})
else:
    content = await read_file_summary({"path": path})
print(content)
```

The script can also stop a loop with `break` as soon as an endpoint reports `"healthy"`, leaving the others unchecked. Both patterns, conditional tool selection and early termination, come with the Claude API's programmatic tool calling (code execution tool `code_execution_20260120` or later).